**Q: Our timeline UI reserves one status line per tool call, since Claude Fable 5.1 writes a note before each call. Safe design?**

That design assumes a regularity that isn't there. Those notes, called progress updates (a beta feature on the Claude API), don't arrive at a fixed rate. Claude Fable 5.1 writes at most 1 update before a tool call, and it can skip any of them. It writes fewer as the effort level goes up, and fewer when tool calls form a long chain.

An update is a `thinking` block, and that block can also come back empty under any `display` value, in which case you should show nothing for it. Build the timeline so that a status line appears only when an update has text.